**Four ways to look back at RingEX Phone activity: a comparison of skills in the RingCentral plugin for Claude**

Four skills in the RingCentral plugin, listed in the Claude marketplace on claude.com, draw on past RingEX Phone activity. According to the plugin's listing, they differ in what they read and what they return.

| Skill | Works from | Returns |
|---|---|---|
| call-recap | One specific recent call in the authenticated user's own call history | A recap with AI notes, transcript excerpts, and whether the call was recorded |
| call-followup-email | A recent call pulled from the user's RingEX call history | A drafted follow-up email, optionally sent |
| communications-brief | Recent calls, SMS, voicemail, contacts, presence and message-store data | A brief over a time window the user chooses |
| fax-inbox | The authenticated user's fax inbox | A clickable list of recent faxes, then details of the selected one |

The first two skills both begin from a single call but end differently. The call-recap skill reports on the conversation itself. The call-followup-email skill produces a message, and to do so it resolves who was on the other end of the call and what that person's email address is. Sending the draft is optional.

The communications-brief skill is organized around a period of time instead of one item. Windows such as the last 24 hours, the last 3 days or the last week are available, and the user picks which applies.

Faxes have a skill of their own. After the user selects an entry from the list, fax-inbox reads back the fax's sender and time, along with the cover-page text when that text is available.